# Questions and Answers on the Claude Slack App's Scopes

**Which scopes does the Claude app request when it is installed for Claude Tag?**
It asks for bot scopes that cover reading and posting in channels it's a member of, reactions, files, canvases, user lookup and public-channel search. The canonical list is Slack's install consent screen, because releases can change the set.

**Do those scopes open every channel to Claude?**
No. Reading and posting are confined to direct messages and to channels Claude has been added to, and the install adds it to none. A channel's full history is readable only once Claude is added there. Public-channel content can appear through workspace search, as it can for any app with the search scope.

**What is `channels:join` for?**
It allows Claude to add itself to a public channel in three situations: a member selects one of its suggested-channel buttons, a member approves a message Claude drafted in a direct message for that channel, or the channel's name matches an auto-join channel pattern that an admin set. Private channels can't be joined this way.

**Why does it need `users:read.email`?**
With this scope Claude can read the email in a member's profile. Claude uses it for checks such as the email domain when the member connects their Claude account. The scope connects nothing by itself; each member still runs the Connect step in Slack.

**Does any scope reach GitHub, Google Drive or a data warehouse?**
Installing grants none of that access. Credentials for those systems, or anything else, are provisioned separately by an Owner or a Claude Tag admin of the Claude organization. They are kept on Anthropic's side rather than in Slack.